Priya's company reaches Claude through Amazon Bedrock, and she works in a terminal all day. A colleague mentioned Code Mode, and she wanted to know whether it works in her setup.

It does, as of Claude Code 2.1.331. That release added Code Mode support in terminal sessions on four platforms: Amazon Bedrock, Google Cloud's Agent Platform, Microsoft Foundry and Claude Platform on AWS. Priya needs that version and a terminal session on one of those four.

Her team also relies on MCP tools whose descriptions spell out limits, accepted formats and default values. Version 2.1.331 improved Code Mode tool search on that point: it now shows more of an MCP tool's description, with its limits, formats and defaults.